# How to Give Claude Tag Access for One Kind of Work

In Claude Tag, the Claude app for Slack, a **bundle** packages what Claude needs for one kind of work. It is a named set of connectors, repositories, allowed domains, plugins, and instructions. Support triage is a typical example.

**Who can do this.** You need to be an Owner or a Claude Tag admin. A Claude Tag admin is a member of your Claude organization whose custom role includes the **Claude Tag Admin** permission, which is available on the Enterprise plan. That person manages bundles, chooses where they apply, and edits workspace and channel settings without holding the Owner role.

**Steps**

1. Open `claude.ai/admin-settings/claude-tag`.
2. Under **Claude's access**, go to the **Bundles** tab.
3. Create the bundle for the work in question, for example support triage, with the connectors, repositories, allowed domains, plugins, and instructions that the work calls for.
4. Add the places where the bundle applies. A place can be all of Slack, a workspace, or a channel.

**Reusing the bundle.** One bundle can apply in many places. If three channels all handle support, add each channel as a place for the same bundle.

**Matching channels by name.** An Owner has one more option: applying a bundle to every channel whose name matches a pattern. If you are a Claude Tag admin and your support channels share a naming convention, either add them as individual places or ask an Owner to apply the bundle by pattern.